**Q: I'm new to this. When I ask the data-context-extractor skill to set things up for our warehouse, what happens first? Does Claude pull details on every table we own?**

It doesn't pull details on every table. In the first phase of Bootstrap Mode (the mode that creates a new skill), this Data Analyst plugin skill from anthropics/knowledge-work-plugins has Claude ask, "What data warehouse are you using?" Common options are BigQuery, Snowflake, PostgreSQL/Redshift and Databricks. Claude connects with the query and schema tools that the skill calls `~~data warehouse`, and if that is unclear, it checks which MCP tools are available in the current session. It then lists the datasets or schemas, asks "Which 3-5 tables do analysts query most often?" and pulls schema details for those key tables.